**`ALLOW_ENVIRONMENT_KEY_IN_SANDBOX`**

`ALLOW_ENVIRONMENT_KEY_IN_SANDBOX=true` is an optional entry in the Modal secret used by the Modal demo of the `anthropics/claude-quickstarts` repository. It matters for environments that do not issue per-session secrets. Without it, the webhook force-stops a work item that has no secret and logs `REFUSED`. With it, the item runs anyway with the environment key inside the Sandbox, and skill downloads are restored. The setting should be added only when every session in the environment trusts every other.